After a reorganization at a nonprofit, the reporting coordinator faces a pile of outdated finance dashboards. Some should go entirely, while others only need one page or one section taken out. He wonders whether Claude's tools for this are all-or-nothing.

The tool list for Aleph, a finance data plugin in the Claude Marketplace, shows five separate dashboard deletion tools:

- `delete_dashboard`
- `delete_dashboard_page`
- `delete_dashboard_section`
- `delete_dashboard_theme`
- `delete_dashboard_custom_data_connect`

The names distinguish a whole dashboard from its parts. A dashboard that is no longer needed corresponds to `delete_dashboard`, while a single outdated page or section corresponds to `delete_dashboard_page` or `delete_dashboard_section`. The remaining two names refer to a dashboard theme and a dashboard custom data connect. Aleph's listing names these tools without describing their inputs.